All outbound API traffic at a music-lesson marketplace passes through a small in-house gateway that forwards only the headers on its allow list. A developer adding a teacher-matching agent needs to tell the gateway's owner what this new kind of request must carry.

The agent runs on Claude Managed Agents, and Managed Agents requires one beta header value:

```
managed-agents-2026-04-01
```

Beta headers give access to experimental features and new model capabilities before they become part of the standard API. Managed Agents is in beta on both the Claude API and Claude Platform on AWS, which is why its requests need this value. The developer asks the gateway's owner to let the beta header through with the string exactly as written, date suffix included, so that the teacher-matching agent's requests arrive with it intact.